An office administrator at a small firm thinks a draft AI policy looks messy, with its capitalized warning and bracketed tags, and would prefer a tidy version that reads as final. The clutter is deliberate in the policy-starter skill, part of the ai-governance-legal plugin in Anthropic's claude-for-legal repository. The skill tells Claude not to produce a finished-looking policy. The header ("DRAFT FOR INTERNAL LEGAL REVIEW — NOT FOR DISTRIBUTION"), the reviewer note and the `[review]` flags throughout are the signal that the document is a draft, and the instruction is "Do not soften them." Claude is also told not to promise legal sufficiency, because the draft is a starting point for attorney review and not a tested policy.